A junior developer named Tomás is writing his first Terraform block that lists skills through Anthropic's provider. Before he runs anything, he asks a colleague which settings he must fill in.

None are required. The `anthropic_beta_skills` data source in the Anthropic Terraform provider (`anthropics/anthropic`, in public beta) takes three arguments, and all three are optional:

- `betas` is a List of String, holding extra values for the `anthropic-beta` header.
- `max_items` is a Number that caps how many items are fetched.
- `source` is a String that filters skills by where they come from.

An empty block is therefore valid, and Tomás can add arguments as he needs them:

```hcl
data "anthropic_beta_skills" "everything" {}

data "anthropic_beta_skills" "narrowed" {
  source    = "custom"
  max_items = 10
}
```

The results come back in `items`, which is read-only and is not something he sets.